**Showing a drawing label beside its asset name**

A drawing may say `Haas VF4 #2` where the plant's data says `HAAS-VF4-02`, so a proposed match displays both exactly as written and explains whether it rests on name, cell, or both. The asset side always comes from the asset list in the consolidated dataset, never from recollection of past runs. Alongside the match, each machine's row holds the verbatim label, the `clear` or `unsure` read mark, and a plain-language position. The Claude for Manufacturing floor-view setup groups these rows into a table per area, ordered as the drawing is, never one long list.